**List-price counting in the Linked billing spend cap**

An app's spend cap under Linked billing (Claude Platform, beta) limits what the app can bill a customer monthly, and it measures two things: token costs and web search fees. Both are counted at list prices, with no negotiated discount applied. The figure that the cap tracks can therefore differ from the customer's bill. For an organization with a discount, the cap can be reached before the bill shows that amount.